**Q: I want to try a SCIM resync in our Claude Enterprise sandbox org first so the main org isn't touched. Is the sandbox isolated?**

Not if the two share a parent organization. SCIM resyncing in Claude Enterprise cascades to child organizations: when multiple organizations with SCIM provisioning sit under the same parent organization, resyncing one triggers resyncing in the others. Sandbox organizations sharing that parent are included.

So if your sandbox and your main organization both use SCIM provisioning under one parent, a resync in the sandbox also resyncs the main organization, and the reverse holds too. Before triggering a manual resync in any of them, check which other SCIM-provisioned organizations share the parent.